# How to Prepare and Check Your Work on the Computer Use Demo

These steps apply to the Computer Use Demo quickstart in Anthropic's anthropics/claude-quickstarts repository and follow its `CONTRIBUTING.md`.

**1. Build a virtual environment.** Create it, then activate it with the command for your platform:

```bash
python -m venv .venv
source .venv/bin/activate  # On Unix
# or
.venv\Scripts\activate  # On Windows
```

**2. Add the development dependencies and the hooks.**

```bash
pip install -r dev-requirements.txt
pre-commit install
```

The second command installs the hooks for Pre-commit, the tool that the project uses for automated checks before commits.

**3. Lint and format with Ruff.** The rules that the project enables are listed in `ruff.toml`.

```bash
ruff check .
ruff format .
```

The first command lints the code and the second formats it. Type checking is the job of another tool, Pyright, whose configuration is in `pyproject.toml`.

**4. Write and run tests.** Put tests for new functionality in the `tests/` directory. Look at `tests/tools/` for existing patterns to follow, and use pytest fixtures where they are appropriate. Then run:

```bash
pytest
```

Your tests have to pass in async mode, a setting that is also configured in `pyproject.toml`.

**5. Commit with a signature.** Every commit must be signed, so use `git commit -S`. Give it a clear, descriptive message in the present tense ("Add feature" is the accepted style, "Added feature" is not), and reference the issue number when one applies.